**After a restart picks up an interrupted turn, how do I know which reply is the new one?**

*My TypeScript Agent SDK app runs with `CLAUDE_CODE_RESUME_INTERRUPTED_TURN`. When Claude Code continues a turn after a restart, I can't separate that output from the attempt that got cut off.*

Check the `resume_reason` field. Claude Code sets it on a turn that continues one a restart interrupted under `CLAUDE_CODE_RESUME_INTERRUPTED_TURN`, and it states why the turn is a continuation. Its purpose is to let your application tell the continued turn's reply and result from those of the interrupted attempt. The value is a short lowercase token, such as `interrupted_turn`. You need Agent SDK v0.3.268 or later to get the field.

```typescript
import { query } from "@anthropic-ai/claude-agent-sdk";

for await (const message of query({ prompt: "Hello" })) {
  if ("resume_reason" in message) {
    console.log("Continued turn:", message.resume_reason);
  }
}
```